**Why would a Claude Console admin need extra IAM permissions just to ask for higher limits on Claude Platform on AWS?**

**Request higher limits** goes through the AWS gateway, where IAM governs access, so the Admin role alone doesn't cover it. The IAM principal you sign in with needs two actions:

```text
aws-external-anthropic:ListAccountRateLimitIncreaseRequests
aws-external-anthropic:CreateAccountRateLimitIncreaseRequest
```

They fail differently. Lacking the `List` action, you never see the button: the **Rate limits** page shows **Contact sales** in its place and gives no error message. Lacking the `Create` action, you get an error when you send the form.

Both actions are account-scoped, so allow them with `"Resource": "*"`.